**Review of a draft Windows deployment plan for Claude Desktop (Claude for Government)**

An IT administrator finished a pilot on one laptop and drafted the four plan lines below. The reviewer's comments follow each line.

> *Draft:* "Install the app everywhere. It will find our agency's deployment on its own."

It will not. Claude Desktop connects to claude.ai after a fresh install. The bootstrap address is what points it at Claude for Government, and the agency's settings come down at sign-in. Deliver the address as Windows machine policy before the app.

> *Draft:* "Retype the pilot configuration by hand for the management system."

There is a shorter route. On the pilot machine, reopen Configure Third-Party Inference from the Developer menu and use Export, which makes files for your management system.

> *Draft:* "Install the MSIX package for each user, and write our own Intune scripts."

Change this to a machine-wide deployment of the MSIX package. Anthropic publishes Intune scripts as well as an offline installer, so check those before writing anything new.

> *Draft:* "Enable Virtual Machine Platform on the pilot laptop only, after launch."

Cowork needs this Windows feature, as some of the app's features use a virtual machine. It has to be enabled on each Windows device before rollout, and each device must be restarted afterward. The step that happens on a single device is the readiness check: download it from the Claude for Government documentation and run it on one device to confirm that a hardware model can run the virtual machine.